**Miro connector: image and table tools**

The Miro connector gives Claude three tools for images and three for tables on Miro boards. Its claude.com marketplace listing names them as follows:

```
image_get_data
image_get_upload_url
image_get_url
table_create
table_list_rows
table_sync_rows
```

Images and tables both appear in the connector's use cases for building new boards and for laying out research findings.